**Beyond the guided steps, does the MCP Server Dev plugin come with any reference material? I mostly care about auth and security.**

Both topics are included. The skills in the MCP Server Dev plugin for Claude (`build-mcp-server`, `build-mcp-app` and `build-mcpb`) each include reference files for building MCP (Model Context Protocol) servers. Those files cover five subjects: auth flows, widget templates, iframe sandbox constraints, manifest schemas, and security hardening guidelines. For your interests, the auth flows and the security hardening guidelines are the relevant ones. The iframe material relates to interactive MCP apps, whose widgets render in chat through sandboxed iframes.